**Unarchive** restores a Claude project that you archived. Because archiving hides the project from the sidebar, you reach it by opening it from the Projects page, where you then click **Unarchive**. Archiving also stopped the project's running cloud threads, so follow up by telling Claude in the project conversation which work to pick up. Projects are in public beta on Pro, Max, Ultra, Team, and Enterprise plans.